Amazon Bedrock, Google Cloud's Agent Platform, Microsoft Foundry, Claude Platform on AWS, and a Claude apps gateway are connections that make a Claude Code session ineligible for the HIPAA configuration. An LLM gateway, or any other custom value of `ANTHROPIC_BASE_URL`, has the same result. Eligibility requires a Claude Enterprise account connecting directly to the Claude API. Developers can still use Claude Code over the other routes, without the HIPAA configuration applied.